A Claude Enterprise admin with a question about the organization's usage or spend can ask it in everyday words. The answer comes back as a chart together with a brief summary, and it is based on the same analytics that the account already provides. The tool in Analytics that accepts these plain-language questions is Analytics chat.